A user who has switched on an orchestration mode, the session setting for default fan-out to parallel subagents, should not have to approve each workflow again. On the Claude API the developer arranges this in the description of the orchestration tool: the text states that, while the mode is active, the model should write and launch a workflow for each substantive task and skip the request for permission. This grant is conditional on the mode being on, and Anthropic's example calls it standing consent.